`GET /v1/compliance/organizations` and `GET /v1/compliance/organizations/{org_uuid}/users` are two listing endpoints in Anthropic's Compliance API. The first, "List organizations", returns the organizations that sit under the parent organization. The second, "List organization users", returns the current user members of one organization, which is identified by the `{org_uuid}` path parameter.

```http
GET /v1/compliance/organizations
GET /v1/compliance/organizations/{org_uuid}/users
```